"Which files do we touch, and in what order?" An engineering manager asks this before approving work on a notifications feature, and she also wants the reasoning behind the design. The `code-architect` agent from Anthropic's Feature Development Plugin, which designs feature architectures and implementation blueprints, returns output that covers these points. It reports the patterns and conventions it found in the codebase. It states an architecture decision together with its rationale and provides a complete component design. An implementation map names the specific files involved, and a build sequence lays out the work in phases. The agent runs automatically in Phase 4 of the plugin's `/feature-dev` workflow, and her team can also invoke it manually when they want architecture design alone.